Turning a product requirements document into a legal memo in a team's house format takes several ordered steps: gathering the document and its related material, going through all framework categories, and rating every finding by the team's calibration table. Anything novel is called out explicitly. Where a launch tracker is connected, the ticket also receives a summary. Claude is given this sequence, to follow after loading the plugin's configuration, by launch-review, a skill in the product-legal plugin that Anthropic publishes in its claude-for-legal repository.